**OAuth notes in the Zoom Phone environment variable reference**

The Zoom Phone environment variable reference, a file in the partner-built Zoom plugin for Claude, ends with notes that include two OAuth rules. The first reads "Keep OAuth secrets server-side only." The second reads "Re-authorize app after changing scopes." Scopes are the permissions that an OAuth app requests, so changing them on a Zoom app calls for authorizing that app again.